A Go developer adding async tools to a Claude API application has two tempting shortcuts, and both are wrong. Handing the tools to the SDK's beta tool runner fails as a plan because the runner doesn't support them. Reusing the standard hand-written tool loop is also a mistake, since async tools come with a loop pattern of their own. The correct build is a manual loop written to the dedicated async-tools pattern.